**My guess is that BlueFlame AI picked Claude largely because finance clients are cautious about risk. Is that right?**

That matches the company's account. BlueFlame AI selected Claude specifically to meet the stringent requirements of financial institutions. Its CTO, Ed Chu, said in Anthropic's case study that such institutions "have very low risk tolerance." He also gave his view of how the vendors compared: "From a trust and security perspective, Anthropic was clearly ahead of the competition." That comparison is Chu's own judgment as a customer explaining BlueFlame's choice.